Claude Academy's "What happens when you talk to AI?" covers two topics in 5 minutes of video. The first is the prediction process behind every AI output, since AI models like Claude work by prediction. The second is practical: how a person can better interpret the responses that come back from an AI such as Claude.